**Q: I'm new to the Commercial Counsel Plugin. Where does escalation-flagger get our approval rules, and what happens if we never wrote them down?**

The escalation-flagger skill in anthropics/claude-for-legal reads them from the `## Escalation` section of your practice profile, the file at `~/.claude/plugins/config/claude-for-legal/commercial-legal/CLAUDE.md`. That section holds the escalation matrix, which sets out who approves what.

When the section is missing or vague, the skill tells Claude to say so. The plugin's cold-start interview, the first-run conversation that learns how your team works and writes the profile, should have captured the escalation rules. If it didn't, the practice profile needs editing.